**Q: If I build a PDF-only parser for state Medicaid manuals, which states would it miss?**

The `STATES.md` checklist in the fraud-detection skill of Anthropic's anthropics/healthcare repository notes several states whose manuals come in other formats, including these four. Maine's MaineCare Benefits Manual (10-144 CMR Ch.101) has about 55 Chapter II per-service sections, all in DOCX. Arkansas publishes a Section II DOCX file per program at `/wp-content/uploads/<SLUG>_II.docx`, with Sections I and III shared. Montana's roughly 36 per-service manuals are HTML pages at `/manuals/<slug>`, with no PDFs, and they can be enumerated through `sitemap.xml`. Rhode Island is mixed: some manuals are versioned PDFs, while the Physician, Pharmacy and Home Health manuals exist only as HTML.